**We only want our CI pipeline to drop a plain "build passed" line into Zoom chat under an engineer's name. I figure the user-level API is enough and we don't need a bot. Correct?**

Correct. The API Selection Guide in the Zoom Plugin, part of Anthropic's knowledge-work-plugins repository, recommends the Zoom Team Chat API for notifications sent from scripts or CI/CD. It also recommends it for sending simple text messages programmatically, for automating user-level messaging, and for messages that should appear as sent by a specific user. The condition attached is that you don't need interactive components such as buttons or forms. If the build message later needs an Approve button or a form, that falls to the Zoom Chatbot API instead.